"Do I need to restructure my whole system prompt?" asks a developer whose Claude Fable 5.1 agent patches build scripts for an audiobook app. The agent works through a shell and an editor, and it checks unrelated files in separate turns, which makes each job slower and more expensive.

One sentence placed at the end of the current request addresses this:

```text
First privately list what you need next; then request every item that doesn't depend on another's result in this one response.
```

Claude Fable 5.1 might make independent tool calls one turn at a time in coding and computer-use loops when those calls are implied rather than requested. The developer appends the sentence every time tool results go back, either as a turn-scoped system message (beta header `mid-conversation-system-clear-at-2026-08-21`) or, without the beta, as a text block after the `tool_result` blocks.